Lawyers who work in iManage, Everlaw, CourtListener, DocuSign or Ironclad can find data connectors for those legal-specific systems, among others, in one of Anthropic's GitHub repositories. General productivity tools are covered too, with Box, Slack and Google Drive named. All of these are MCP connectors, and they ship as part of Claude for Legal at anthropics/claude-for-legal.